**Following the KMS key through the EFS CloudFormation template**

One AWS KMS key, with the logical name `RetentionKey`, encrypts the customer-held S3 bucket for Enterprise Frontier Safeguards (EFS). It appears in the stack's outputs, in write conditions and in grants.

**As an output.** `KeyArn` reports the key's ARN. Beside it are `BucketName`, `BucketRegion` (the region of both bucket and key) and `TemplateVersion`, whose value is `"2"`. These come from deploying the file supplied in the **Connect storage** dialog box, which is the only file a customer runs. The published copy of the template exists for review.

**As a write condition.** The transcripts and review roles hold no `s3:PutObject` grant that omits the key. This condition block is from the statement for review summaries and notices:

```yaml
Condition:
  StringEquals:
    s3:x-amz-server-side-encryption: aws:kms
    s3:x-amz-server-side-encryption-aws-kms-key-id: {"Fn::GetAtt": [RetentionKey, Arn]}
  "Null":
    s3:if-none-match: "false"
  StringNotEquals:
    aws:SourceIdentity: anthropic-efs-review-removal
```

A write has to request `aws:kms` and name the key by its full ARN. Transcripts, setup probes, review cases, summaries and notices all end up encrypted under it. The `Null` lines are a separate rule: the request must include `If-None-Match`, so S3 turns away a write to a name that is taken. Transcripts and `transcripts/test-setup/*` probes have that rule too. Review cases have the encryption rule without it.

**As a grant.** The verify, transcripts and review roles each contain `EncryptAndDecryptThroughS3`, which allows `kms:GenerateDataKey` and `kms:Decrypt` on the key provided that `kms:ViaService` equals `s3.${AWS::Region}.${AWS::URLSuffix}`. The verify role has one more permission on the key, `kms:DescribeKey`, and that statement has no `kms:ViaService` condition.